A network engineer, Fatima, opens her monitoring dashboard and finds a string of blocked connections from developer laptops to Anthropic and GitHub. The developers insist that Claude Code is pointed at the company proxy, and their prompts get answered normally. The firewall allows outbound connections only to that proxy.

Both observations are consistent. The LLM gateway carries Claude Code's model requests, but Claude Code also sends nonessential background traffic outside the gateway path, to Anthropic and to third-party services such as GitHub. That traffic includes version checks, telemetry, release notes, and similar requests. On a network that only allows egress to the gateway, these requests fail and can appear as blocked connections in egress monitoring.

Setting `CLAUDE_CODE_DISABLE_NONESSENTIAL_TRAFFIC=1` alongside the gateway variables turns the traffic off. It also disables auto-updates, so Fatima's team needs another update path.